Steering what Claude says and keeping the reply brief were handled by two different controls in Claude API guidance from July 2024, written in the Claude 3 era. For brevity, a limit on output length is set with the `max_tokens` parameter. For steering, a developer could supply part of the response as an assistant message in the messages list, a technique called pre-filling.